How can a pest-control routing service tell that its copy of Anthropic's qualifying-companies file has gone stale? One engineer there proposes comparing row counts, which would miss a change in which one company joins and another leaves.

The file is the eligibility list that platforms use to decide which end customers can get zero data retention (ZDR) on the models that the check covers. Anthropic can add companies and remove them, and each change becomes a new version, identified by an ID that starts with `elst_`. The ID is therefore the thing to compare:

1. Repeat the first request used when downloading the list with the API.
2. Compare the ID with the one the service holds.
3. If the ID changed, download the new file.

The new file is then used for pest-control companies that haven't been marked yet. Marks made earlier are unaffected by it.